Resource boundaries, in Anthropic's guide "Zero Trust for AI agents", are isolation mechanisms that contain the blast radius of a compromised agent. They work by preventing lateral movement between agents and by limiting what compromised agents can reach. The guide considers them necessary because, even with perfect access controls, a compromised agent can exploit the permissions it was granted to attack adjacent systems.